**Decision guide: matching legacy code to an example in Anthropic's Code Modernization Playbook**

The playbook pairs each modernization use case with a Claude Code sample scenario and illustrative code. The shape of the legacy code suggests which example is closest.

**If the logic sits in C structs, look at language migration.** The playbook's C `ClaimRecord` struct holds amounts as `double` values, and status codes are characters set by `#define`, as in `#define APPROVED 'A'`. Its Java counterpart is a `ClaimProcessingService` class annotated `@Service` and `@Transactional`. The new `ClaimRecord`, marked `@Data` and `@Builder`, uses different types:

```java
    private BigDecimal claimAmount;
    private BigDecimal deductible;
    private BigDecimal coverageLimit;
    private ClaimStatus approvalStatus;
```

**If the work runs as a scheduled batch job, look at platform modernization.** The retail scenario supplies a Claude Code prompt that names the job's location, the target form and the language: "Convert the batch job in /inventory/daily_reconciliation to a serverless function written in Python3."

**If one method does several jobs, look at architecture transformation.** In the playbook's trading monolith, a single `@Transactional` method called `executeTrade` validates the order, calculates risk, inserts the order and settles it synchronously, and that settlement causes bottlenecks. The risk step compares VaR (value at risk) with the account limit:

```java
    RiskMetrics risk = calculateRisk(request, currentPosition);
    if (risk.getVaR() > getAccountLimit(request.getAccountId())) {
      return TradeResult.rejected("Risk limit exceeded");
    }
```

The related sample scenario describes an unnamed financial services firm that used Claude Code to break such a trading system into microservices. To find natural service boundaries, Claude Code analyzed millions of lines of code, and it located them around order management, risk calculation and settlement processing.